Between appointments, a mobile dog groomer has five minutes to review four emails planned for a local kennel. She can't read all four carefully, but she wants to know what goes out first and what follows.

The output template of the outreach-composer skill, part of Anthropic's Small Business plugin, is laid out for that kind of review, since it assumes that owners read message one closely and skim the rest. Claude shows Message 1, which sends immediately, in full with subject and body. Messages 2–4 appear as a table:

```
| # | Day | Subject | Angle |
|---|---|---|---|
| 2 | +4 | <subject> | <one line> |
| 3 | +11 | <subject> | <one line> |
| 4 | +21 | <subject> | <one line> |
```

The follow-ups fall on days +4, +11 and +21, each with a one-line angle. If she wants to read them word for word, their full text is available on request.